`Error: Invalid --agents configuration:` is what Claude Code prints when the value passed to `--agents`, the flag that carries CLI-defined subagent definitions, is invalid. The lines below it describe what failed:

```text
Error: Invalid --agents configuration:
<what failed>
```

`claude` exits with code 1 instead of starting the session. Fix each problem the message lists and run the command again. Before v2.1.242, Claude Code started the session anyway. The check does not apply under `--safe-mode`, or to an inline JSON value used with `--resume` or `--continue`.